**Checking which claims a gateway receives from Claude Desktop**

To see exactly which claims arrive at your LLM gateway when a Claude Desktop user is signed in through single sign-on, look at the `Authorization: Bearer` value on an incoming request and base64-decode the token's middle segment. In an ID token, expect `sub`, `email`, and `name`, which are standard OIDC claims, along with anything else your identity provider attaches for `profile`. That set is what you get when the app requests its default scopes, `openid profile email offline_access`.